**Building a model picker for agents with permission policies**

*Our internal tool lets people choose a model for their agent. I've got the 4-series covered. What newer IDs belong in the dropdown if permission policies have to be supported?*

Beyond the 4-series, permission policies in Claude Managed Agents (beta) support fourteen model IDs:

| Family | Supported IDs |
| --- | --- |
| Opus | `claude-opus-5-6`, `claude-opus-5-5`, `claude-opus-5` |
| Sonnet | `claude-sonnet-5-6`, `claude-sonnet-5-5`, `claude-sonnet-5` |
| Haiku | `claude-haiku-5-5` |
| Fable | `claude-fable-5-2`, `claude-fable-5-1`, `claude-fable-5` |
| Mythos | `claude-mythos-5-2`, `claude-mythos-5-1`, `claude-mythos-5`, `claude-mythos-preview` |

The version numbers aren't parallel across families, so don't generate the IDs from a pattern. Opus and Sonnet appear as 5, 5.5 and 5.6, Fable and Mythos as 5, 5.1 and 5.2, and Haiku only as 5.5. Mythos also has a preview model.